**"Summarize up to here", `/feedback` and `--cwd` in Claude Code 2.1.141**

"Summarize up to here" is an option added to the Rewind menu in Claude Code 2.1.141. It compresses earlier context while keeping recent turns intact. In the same release, `/feedback` gained the ability to include recent sessions, from the last 24 hours or 7 days, for issues spanning more than the current session. The `claude agents` session list also got a flag that scopes it to a directory:

```bash
claude agents --cwd <path>
```